**Simplest plan for pushes: put our org's long-lived token in the runner image that all Claude Code self-hosted sessions share. Any reason not to?**

A strong one. A credential in the image is available to every session that image runs, whoever started it, so long-lived or broadly scoped push credentials don't belong there.

Mint credentials per session instead. Have your wrapper script exchange the session JWT with your own token service for a short-lived, least-scoped token based on the session's creator. Pair this with an ephemeral per-session container, destroyed when the runner process exits, which requires `--capacity 1`. Behind a self-hosted Agent Proxy, the JWT exchange needs a runner that registers directly. Self-hosted environments are in public beta on Team and Enterprise plans.